Technically complex tasks and simpler summarization tasks went to different models in the multi-agent system that Grafana Labs built for observability work. According to Senior Product Manager Maurice Rochau, the complex work was handled by Claude Sonnet 3.7 and the summarization by Claude Haiku 3. Anthropic's case study noted that Sonnet 3.7 was "soon to be 4." The two served as the main models behind Grafana Assistant.